Anthropic's Code Modernization Playbook says that security vulnerabilities multiply in legacy systems because those systems no longer receive patches or updates from vendors, who have long since moved on to newer technologies. Every unpatched vulnerability, it says, is a potential entry point for malicious actors. The guide also notes that legacy systems often lack the monitoring and security controls that modern architectures provide by default.